An engineer at a hotel chain is wiring Claude to the internal room inventory service. He has the signing authority's certificate and its private key in one folder and wonders who can register the authority, and which files that person needs.

For an MCP tunnel in Claude Enterprise that uses your own certificates, an Owner or Primary Owner adds the certificate authority (CA). The engineer sends that person `ca.crt` and keeps the CA key secret, so zipping up the whole folder would be a mistake.

The Owner goes to **Organization settings > Tunnels** in claude.ai, at https://claude.ai/admin-settings/tunnels, and opens the tunnel's page. There, the Owner adds `ca.crt` with **Add certificate**. This has to happen before the engineer deploys a server certificate from that CA, since requests fail unless the CA is active on the tunnel.